# Choosing how to launch the MCP Inspector web client

The MCP Inspector web client starts you on the Servers screen. Each row there stands for one MCP server and gives its transport, its connection state and a control for opening that server's settings. The launch command decides where the rows come from and whether you can change them.

**You want a list you can edit, with no setup.** Run `mcp-inspector --web`. The list is the default catalog, `~/.mcp-inspector/mcp.json`, which is seeded on first launch.

**You want an editable list in a file you choose.** Pass `--catalog <path>`. The Inspector uses that file and fills it with the sample servers if it is missing.

```bash
npx @modelcontextprotocol/inspector --catalog ./mcp.json
```

**You have a file that must stay untouched.** Pass `--config <path>`. The file is read-only: the Inspector never writes to it or seeds it, and the list cannot be edited.

**You want to try a single server.** Pass `--server-url <url>` or a positional command. The result is one ad-hoc server, held in memory and not editable.

```bash
npx @modelcontextprotocol/inspector node build/index.js
```

Seeding means that the web client adds three sample servers to a new catalog:

1. a filesystem server scoped to `/tmp`,
2. the canonical "everything" reference server,
3. the MCP org's hosted example server, which uses Streamable HTTP and OAuth via dynamic client registration.

The samples are specific to the web client. The Inspector's CLI and TUI seed an empty catalog.